A warehouse supervisor notices that a delivery schedule has moved to a different folder and wants to know whether a colleague did it by hand or asked Claude to do it. Her company keeps these files in Voltn, a European file sharing and collaboration platform, and uses the Voltn connector for Claude. According to the connector's listing, every action taken through it is recorded in Voltn's audit trail, the platform's log of actions. Each record includes the connector's identity and the originating IP address. Going by the listing, a move made through Claude appears in that trail with the connector identified and the address the request came from, which gives the supervisor something concrete to check.